A name that is correct in one version of the Zoom Meeting SDK may differ in another, because SDK and API names can drift between versions. For that reason, names should be checked against the current docs or the raw docs before a release goes out. This caution appears in the Meeting SDK Android runbook of the Zoom plugin for Claude, in the anthropics/knowledge-work-plugins repository.